**Our service account can `GetWorkspace` on Claude Platform on AWS, and now it needs to enumerate all workspaces. Same statement, one more action?**

Not if that statement is scoped to a workspace ARN. `ListWorkspaces` is an account-scoped action, so a statement whose resource is a single workspace does not grant it. Add a separate `Allow` statement with `Resource: "*"` to the IAM policy:

```json
{
  "Effect": "Allow",
  "Action": "aws-external-anthropic:ListWorkspaces",
  "Resource": "*"
}
```

Actions such as `GetWorkspace` and `CreateInference` can stay in the statement that names the workspace ARN. Even `aws-external-anthropic:*` on a workspace ARN does not help here, because the ARN constraint silently filters out account-scoped actions like `ListWorkspaces`.